While tidying his agent's instructions, a data engineer named Ravi moved the list of system quirks into a side file. Soon the agent queried the `users` table without `WHERE deleted_at IS NULL` and counted deactivated accounts. The query ran cleanly, so nothing prompted it to look up the warning.

In an Agent Skill, those quirks are called gotchas: environment-specific facts that defy reasonable assumptions. They belong in `SKILL.md`, the main instruction file, so the agent reads them before it runs into the situation. A separate reference file can work, provided the skill says when to load it. The risk is that with a non-obvious issue, the agent may not recognize the trigger at all. Ravi moves the soft-delete note back into `SKILL.md`.